**Hi! I'm building a chat interface on the Claude API and would love for people to see something while Claude works on a hard question. Can I show what it's reasoning about live?**

You can stream a summary of Claude's thinking, the reasoning it does before answering. Your app displays the summary as it arrives and then displays the answer. The Streaming thinking summaries example shows this pattern: https://platform.claude.com/docs/en/build-with-claude/thinking/examples/streaming-thinking-summaries.

Showing the summary doesn't raise the price. Writing it has no charge, and the bill is identical for every `display` value. If you also track usage while streaming, `output_tokens_details`, which holds `thinking_tokens`, arrives only in the final `message_delta` event.